**Q: How cheap was a prompt cache read relative to normal input when Claude Fable 5.1 came out, and does that affect which cache duration I pick?**

At launch, a cache read on Claude Fable 5.1 cost $0.25 USD per million tokens against $10 USD for input, a ratio of 0.025x. Output was $50 USD, a 5-minute cache write $12.50 USD, and a 1-hour write $20 USD. Cache read pricing differs by model, so don't carry that ratio elsewhere.

It does affect the choice. A keep-alive request re-reads the cached prefix with `max_tokens: 0` to keep the 5-minute cache warm, and at that read price the re-reads cost less than the premium for 1-hour writes. The exception in Anthropic's measurements was 45-minute pauses, where keep-alive requests exceeded the premium.